**Reading an agent memory store on Amazon Bedrock from Terraform**

Agent memories on Amazon Bedrock can be held in a named container called a `memory_store`, and `resources[]` is how a session gets one attached. To retrieve one of these containers in a Terraform configuration, use the Anthropic Terraform provider (GitHub repository anthropics/terraform-provider-anthropic), which offers the data source `anthropic_beta_bedrock_memory_store` for the job. Because the provider is public beta software, later changes may break an existing configuration and call for edits.